**Submitting 50 scanned pages in one Claude API call**

Fifty page scans fit in a single API request, since the ceiling is 600 images, or 100 on models whose context window is 200k tokens. They would not fit one claude.ai turn, which takes 20. Each scan must be JPEG, PNG, GIF, or WebP. Because the count exceeds 20, a stricter dimension limit applies to all of them, and keeping both sides at 3,000 px or less stays under it on every platform. Images over that stricter limit are rejected with an `invalid_request_error` that mentions "many-image requests".